Clusters that deploy a Claude Enterprise MCP tunnel through Argo CD or `kubectl apply` (including Kustomize) borrow the Helm removal steps whenever their tool lacks its own. They scale down and wait, with Argo CD's automated sync disabled beforehand.

```bash
kubectl -n mcp-tunnel scale deployment/mcp-tunnel --replicas=0
kubectl -n mcp-tunnel wait --for=delete pod --timeout=330s \
  -l app.kubernetes.io/instance=mcp-tunnel,app.kubernetes.io/component=gateway
```

When the pods have gone, Argo CD users delete the install's Application, and `kubectl apply` users delete the resources in its manifests. Those deletions stand in for the omitted `&&` and `helm uninstall`.